# Inside an Enterprise Managed Auth identity assertion

Enterprise Managed Auth, available on Claude Team and Enterprise plans, connects an organization's users to an MCP connector with no OAuth consent screen. Claude sends the connector's authorization server a signed JWT, the identity assertion, and receives an access token in return. Either Claude or the customer's identity provider issues the assertion. A Claude-issued one decodes to a payload like this:

```json
{
  "iss": "https://identity.anthropic.com/issuers/<issuer-id>",
  "sub": "abcdefghijklmnopqrstuvwxyz",
  "email": "alex@example.com",
  "aud": ["https://auth.example.com"],
  "client_id": "your-registered-client-id",
  "resource": "https://mcp.example.com",
  "scope": "read write",
  "aud_tenant": "your-tenant-id",
  "iat": 1790000000,
  "exp": 1790000045,
  "jti": "ABCDEFGHIJKLMNOPQRSTUVWXYZ"
}
```

Not every assertion has this full set. `scope` and `aud_tenant` may be absent whoever the issuer is, and an identity provider may also omit `email` and `resource` or pick another lifetime.

`aud_tenant` holds the developer's own ID for the customer's workspace (their tenant in the developer's product), for cases where `iss` doesn't pin one down. Administrators type it into Claude for Claude-issued assertions, or into their identity provider if it offers the field. Because Claude never checks it, its only proper use is selecting the workspace.

`resource` says which MCP server the token is meant for. Claude copies it from that server's Protected Resource Metadata. When the metadata can't be fetched, or its value contains a query or names a different server, Claude falls back to the origin of the server's URL, and that origin fails the Resource check unless the developer publishes it.

Three further claims are optional in Claude-issued assertions. `auth_time` records when the identity provider authenticated the user, or otherwise when the user signed in to Claude. `amr` and `acr` are relayed from the identity provider without change. An assertion with no `amr` is not evidence that the user skipped multi-factor authentication.